Cyera appears on the Claude Marketplace under the category of AI Security Platform, and its listing marks it as powered by Claude. The listing opens with a two-sentence tagline: "Trust everything your AI can see and do. Secure your agents from the data layer up." The company's product for Claude environments, described further in the same listing, is called Cyera Agent Guardian.